The `/tabular-review` skill in Anthropic's corporate-legal plugin spot-checks the quotes in its table during normalization. The check covers `verbatim` columns, whose values must be exact text, and the companion quotes attached to every other column. Claude is told to re-open the reviewed document at the cited `location` and compare the stored `quote` with it character-for-character. The rows are a random sample of at least 3–5 per column or 10% of rows, whichever is larger.